Mei teaches an evening programming course and is preparing a lesson on packaging reusable abilities for Claude. She wants official samples and the written specification of the format, rather than something a team shared informally. A search led her to the GitHub repository anthropics/claude-code-playground, and she wonders whether it is the right reference.

It is not, and its skills README says where to go instead: official example skills and the Agent Skills spec live in the GitHub repository anthropics/skills, at https://github.com/anthropics/skills.

The distinction matters for a class. The playground is maintained by the Anthropic DevRel team, is not an official Anthropic product, and describes its contents as "here is what we did", not "here is what you should do". Mei can build her lesson on the spec and examples in anthropics/skills and treat the playground's skills as informal extras.